The RSVPify connector for Claude lists several tools named for guest, seating and check-in work in the RSVPify event platform. Among the tools on its Claude marketplace page are these five:

```
add_guests_from_contacts
add_party_member
assign_guest_to_seat
assign_guests_to_table
check_in_guest
```

Two of the names begin with `add_`, two begin with `assign_`, and `check_in_guest` is the one that refers to check-in.